A study coordinator's hospital ethics reviewers have a local requirement that fits under none of the headings in her protocol draft. She does not want to drop it or wedge it into an unrelated part.

Section 10.2, Additional Considerations, exists for this case. It is part of `FDA-Clinical-Protocol-Template.md`, the template in the clinical-trial-protocol skill of Anthropic's anthropics/healthcare repository. Its instruction asks for a description of any additional considerations not currently covered in the template, and gives particular institutional or IRB-related requirements as examples. IRB stands for Institutional Review Board.

The heading carries only that italic instruction and an `<Insert text>` placeholder, with no example wording. The coordinator deletes the instruction and writes the requirement in. A team with nothing to add still keeps the heading and indicates that it is not applicable.